A dental-supply distributor has Claude re-enter orders into a supplier's web portal by viewing the screen and clicking through forms. One copy of the automation calls the Claude API and another goes through Amazon Bedrock. Both were built on Claude Haiku 4.5, and changing only the model name will not finish the upgrade.

This capability is computer use, and its tool version changes with the model. For Claude Haiku 5.5, `computer_20250124` is replaced by the `computer_toolset_20260801` toolset.

| Deployment | Replace | With |
| --- | --- | --- |
| Claude API | `computer_20250124` | `computer_toolset_20260801` |
| Amazon Bedrock | `computer_20250124` | `computer_toolset_20260801` or `computer_20251124` |

Because `computer_20251124` is an extra option on Amazon Bedrock, the developer who wants one configuration for both copies picks `computer_toolset_20260801`.